"Testers say the menu is awkward to reach and the scene feels uncomfortable after a while." Amara, a UX designer on a museum exhibit for headsets, reads this note the day before her team reviews the design. She wants guidance organized around how people experience the space.

The Meta VR plugin in the Claude marketplace includes a skill called hz-immersive-designer. It guides the design of comfortable, intuitive VR/MR (virtual and mixed reality) experiences for Meta VR and Horizon OS, and UX design review is one of its stated uses.

Four topics are listed for the skill: comfort guidelines, interaction patterns, spatial layout and accessibility. The testers' discomfort falls under comfort guidelines, and the awkward menu touches interaction patterns and spatial layout. Amara selects "Add to Claude" on the plugin's page so that the skill is available for the review.